**Design Note: A Computer-Use Sub-Agent on Claude Haiku 5.5**

*Goal.* Run many short computer-use tasks as sub-agents on the Claude API, replacing an implementation built for Claude Haiku 4.5. Claude Haiku 5.5 is the chosen model because sub-agent tasks are among the high-volume, latency-sensitive jobs it is intended for.

*Toolset.* The agent will use `computer_toolset_20260801`. Computer use with Claude Haiku 5.5 needs this toolset on the Claude API and on Google Cloud, which makes it a breaking change for the Claude Haiku 4.5 code.

*Refusal handling.* Safety classifiers on Claude Haiku 5.5 can end a response with `stop_reason: "refusal"`. This model has no server-side fallback, so the platform will not hand the request to another model. The orchestrator therefore checks `stop_reason` on each response and has its own branch for a refusal, which marks the subtask as not completed and reports it to the parent agent.

*Debug visibility.* Operators want some view of the sub-agent's reasoning when a task goes wrong. Thinking text is omitted from Claude Haiku 5.5 responses unless `display: "summarized"` is set, so debug runs will set it and log the summaries returned.

*Token limits.* The existing per-task limits were calibrated against Claude Haiku 4.5 token counts. The newer tokenizer in Claude Haiku 5.5 turns the same text into about 30% more tokens, so each limit must be recalculated before launch. Otherwise tasks that fit before could hit the orchestrator's caps early.